**Keeping context across follow-up questions**

To have Claude understand a follow-up like "And 3 more?" in light of what came before, the application resends everything said so far. It keeps its own running list of messages and passes the whole list, not just the newest entry, every time it makes another request. This manual bookkeeping is how a multi-turn conversation works with Claude on Amazon Bedrock, where each API call is independent and nothing is saved between calls.